While profiling a tabletop-campaign helper that asks Claude for tavern names and plot hooks, its developer finds the follow-up code running on several different threads and suspects a bug.

In the Anthropic Java SDK, the thread depends on how the callback was attached. A callback chained with `thenApply` before the call finishes is run by the client's completion executor, the pool that starts async requests and processes their responses. Three cases differ:

- A callback added once the future is already complete runs on the thread that adds it.
- Methods ending in `Async`, such as `thenApplyAsync`, do not use the completion executor.
- Handlers for async streams run on the `streamHandlerExecutor`.

The helper attaches some callbacks late, uses `thenApplyAsync` for others and streams its plot hooks, which accounts for the mix in the profile.